**Letting an agent ask for strategic guidance mid-turn**

Partway through a turn, an agent may benefit from strategic input from another model. Claude Managed Agents lets the primary thread of a session consult one, provided that its capability matches or exceeds that of the agent's own model. The setup goes in the agent's multiagent roster, as a `{"type": "advisor"}` entry whose `model` names the one to consult. That consulted model is the session's advisor.